**I tried putting "Engineering Team" in the URL for the compliance group lookup. Isn't the group name what goes there?**

No. The Claude API's Get Compliance Group endpoint, `GET /v1/compliance/groups/{group_id}`, expects the group's ID in the path, not its display name. Its one path parameter is `group_id`, a string holding the group's tagged ID. A tagged ID is an identifier that begins with a type prefix, as in `rbac_group_abc123`. For a group named "Engineering Team" whose ID is `rbac_group_012rppKaSVsmTo6NqRDXQXNF`, the path would be:

```
/v1/compliance/groups/rbac_group_012rppKaSVsmTo6NqRDXQXNF
```

The name comes back to you in the response's `name` field.